**Q: My MCP prompt inserts a document id into its text, and I'm not sure the value lands where I intended. Is there a way to see the final wording Claude will get?**

The MCP Inspector shows it. For a prompt on your MCP (Model Context Protocol) server, the Inspector displays exactly which messages will be sent to Claude, and that view includes how any parameters are interpolated, meaning filled in, within the prompt text. Go to its Prompts tab, choose your prompt and supply the required parameters. If your Python prompt function uses an f-string containing `{doc_id}`, you can confirm that the id you entered appears in the right place in the resulting message.